# Design note: why the permission screen can't be skipped

A permission screen is the page where a person allows an OAuth client, such as Claude, to access their account with your product. For connectors that support signing in with Claude (beta), the authorization server shows it on every request.

**The hint isn't evidence.** The parameter `idp_hint=claude` asks your server to sign the person in with Claude, but anybody can append it to a URL. It establishes nothing about who the person is or which client sent the request. The screen lets the person spot a client that isn't Claude, so it displays the client's name, the host of the client's `redirect_uri`, and the email address of the person's account with you.

**The browser might be in the wrong account.** An emailed sign-in link is one way to trick a browser into another account. The visible email address helps the person notice. To guarantee that the displayed account is the one that connects, embed its ID in the form and compare it on submission with the account logged in to that browser's session. If they differ, show the login page, or render the screen again for the logged-in account.

**The click needs protecting.** Build the allow button as a `POST` form under your cross-site request forgery (CSRF) protection, using a session-bound token. Prevent other sites from framing the screen.

**The form must not leak.** A 307 redirect would forward the form's contents to the client, so redirects after the form use 302 or 303. The final one goes to the `redirect_uri` in Claude's request, with your authorization code and Claude's `state`, and only when you saved that request under 30 minutes earlier.